**My parser treats `human_review` in a Claude API workspace response as a plain string or boolean. Is that the right shape?**

It isn't: `human_review` is an object holding a `type`, and it is nested inside `inference_data_privacy`. The Workspace returned by Get Workspace (`GET /v1/organizations/workspaces/{workspace_id}`, a beta organization workspaces endpoint of the Claude API) has three entries there, `human_review`, `safeguards_storage` and `transcripts_storage`, and each follows the same pattern:

```json
"inference_data_privacy": {
  "human_review": {
    "type": "disabled"
  },
  "safeguards_storage": {
    "type": "internal"
  },
  "transcripts_storage": {
    "type": "internal"
  }
}
```

Read `inference_data_privacy.human_review.type` to get the value. In this example response it is `"disabled"`, while both storage settings have the type `"internal"`.